Graham runs a print shop, and his paper supplier sometimes emails a bill and then mails a copy. He once nearly paid twice, and he wants to know how repeats are spotted.

The ap-processor skill in Anthropic's Small Business plugin runs a duplicate check before it codes bills. A bill is a likely duplicate when any one of three conditions holds:

1. The vendor and the invoice number are the same. The skill says, "This is a duplicate, full stop."
2. The vendor and total are the same, the invoice dates are within 5 days, and one copy has no invoice number.
3. The same vendor and total were already staged or paid in the ledger in the last 90 days.

If Graham's two copies carry one invoice number, the first condition applies. If the number is missing from one copy, matching totals and close dates trigger the second.